**I'm reading the postmortem conventions in the "Ship Your First Managed Agent" workshop. When a bad deploy caused the outage, I figured the write-up should say who pushed it so people know whom to ask. Is that right?**

No. The conventions in `memory-seed/postmortem-conventions.md`, part of that workshop in the anthropics/cwc-workshops repository, call for blameless postmortems. The rule reads: "Name the commit, never the person." A postmortem identifies the change with a reference such as "commit a1b2c3d", where the hash is only an example, and it leaves out the author's name and email.